**Q: Is multiagent orchestration for Claude Managed Agents generally available? Which header, which clouds?**

It is still in beta, and its beta header is `managed-agents-2026-04-01`. The feature, which lets one agent coordinate others within a session, is offered in beta on four platforms:

- Claude API
- Amazon Bedrock
- Claude Platform on AWS
- Claude Models on Google Cloud (Anthropic managed)

Note that Amazon Bedrock and Claude Platform on AWS are separate entries. Bedrock carries a restriction: there, the `multiagent` block in an agent's definition takes only the `coordinator` type, and neither the `multiagent_20261001` type nor advisor models are offered.